**When the slowest tasks come from retrying**

The worst latencies in a Claude API application are not always caused by long generation. Traffic that runs close to the rate limits can draw 429 errors, and retrying after them adds time until those retries make up the slow tail. The remedy is keeping rate-limit headroom. Alongside that, compare the SDK client's timeout and retry configuration with the latency target to confirm that they fit it.